**How to turn a recorded lecture into printed notes with Claude Managed Agents**

This recipe uses tools that come pre-installed in a cloud sandbox, the Linux container that runs a `cloud` environment.

1. **Confirm access.** Managed Agents is in beta, with the beta header `managed-agents-2026-04-01`. You can use it on the Claude API, on Claude Platform on AWS, or on Claude Models on Google Cloud (Anthropic managed), in beta on all three.
2. **Fetch and unpack the material.** The agent has `curl` and `wget` as HTTP clients, `git` for repositories, and `tar`, `zip` and `unzip` for archives.
3. **Pull images from the video.** `ffmpeg` processes audio and video, and ImageMagick (`convert`, `identify`) manipulates the resulting images.
4. **Read the slides.** `tesseract` performs optical character recognition (OCR) and comes with English language data.
5. **Bring in the handouts.** Headless LibreOffice converts office documents. The Poppler utilities (`pdftotext`, `pdftoppm`) and `qpdf` process PDFs.
6. **Clean the text.** `sed`, `awk` and `grep` edit and filter streams, `rg` (ripgrep) searches files quickly, `jq` and `yq` handle JSON and YAML, and `diff` and `patch` compare files and apply changes.
7. **Script the glue in Python.** `python3` runs Python 3.11. Python 3.10, 3.12 and 3.13 are there too, each started by its own command, for example `python3.12`. The package managers are pip, uv and Poetry.
8. **Typeset the notes.** `pandoc` converts between document formats, and TeX Live supplies `pdflatex`, `xelatex` and `latexmk`.

The remaining utilities are `make` and `cmake` for builds, `tmux` as a terminal multiplexer, and the editors `vim` and `nano`. Avoid building the recipe around `docker`, whose availability in cloud sandboxes is limited.